# Comparing Zoom's Narrow Classic Scopes: Tokens, Dial Strings and Phone Numbers

Some of Zoom's classic OAuth scopes (named permissions for an app) map to one API each. The table below compares seven of them as they appear in the scopes reference of the Zoom plugin for Claude, a partner-built plugin in `anthropics/knowledge-work-plugins` whose reference is sourced from Zoom's developer docs.

| Associated API | Scope without `admin` | Scope with `admin` |
|---|---|---|
| Get a meeting SIP URI with passcode | `meeting:write:sip_dialing` | `meeting:write:admin:sip_dialing` |
| Get a meeting's join token for live streaming | `meeting_token:read:live_streaming` | `meeting_token:read:admin:live_streaming` |
| Get a meeting's join token for local recording | `meeting_token:read:local_recording` | `meeting_token:read:admin:local_recording` |
| Get a meeting's archive token for local archiving | none listed | `meeting_token:read:admin:local_archiving` |

Within two of these rows, the paired scopes share a description. Both SIP dialing scopes read "Get CRC dial string with passcode", and both live streaming scopes read "View live streaming meeting token information". The local recording row is different: the scope without `admin` lets an app view a user's local recording meeting token information, and the admin scope extends that to an account's users. The archiving scope, described as "View local archiving meeting token information", is tied to an archive token where the streaming and recording scopes are tied to join tokens.

The Number Management scopes are distinguished by their descriptions. `number_management_numbers:read:admin` is for viewing all phone number detail in "Number Management", and `number_management_numbers:write:admin` is for managing phone number detail there. `number_management_numbers:read:master` has `read` in its name, yet its description covers both viewing and managing a sub account's phone number detail.